After each update, a mobile puzzle game studio gets thousands of one-line player messages: a lost purchase, a refund demand, a bit of praise. The studio needs every message labeled fast and cheaply.

Claude Haiku 5.5 (`claude-haiku-5-5`) suits this kind of ticket routing. It is the fastest and most cost-effective current Claude model, and at `low` effort it handles simple, high-volume requests such as classification. With the Anthropic Python SDK, effort is set in `output_config`:

```python
import anthropic

client = anthropic.Anthropic()

message = client.messages.create(
    model="claude-haiku-5-5",
    max_tokens=2048,
    output_config={"effort": "low"},
    messages=[{"role": "user", "content": classification_prompt}],
)
```

Here `classification_prompt` is a string holding the player's message and the labeling instructions. The larger Claude Sonnet model remains an option if the studio's categories grow numerous or start to need deep expertise or complex reasoning.